"What do you want to measure?" is, in substance, how the interview for building an eval of a Claude app opens. A user can supply the answer up front by writing it after the command name:

```
/claude-api build-eval ticket routing accuracy
```

Any argument passed to `/claude-api build-eval`, a `claude-api` skill command, is treated as the reply to that first question, and Claude confirms it before moving on.